**Acknowledge Work: route and parameters (Claude API, beta)**

Acknowledge Work is a beta endpoint of the Claude API for self-hosted sandbox environments. Its method and path are:

```
POST /v1/environments/{environment_id}/work/{work_id}/ack
```

Both path parameters are strings. `environment_id` identifies the environment, and `work_id` identifies the work item, which is a unit of work waiting to be executed in a self-hosted sandbox. The pre-built environment worker in the SDKs and CLI calls this route automatically, so developers do not need to send the request themselves.